`email-delivery-troubleshooting` is the Proxy Mail QA skill for emails that don't arrive. As described in the plugin's Claude marketplace listing, it finds out why an app's sign-up, verification, login-code, magic-link, password-reset or invite emails aren't arriving, and it fixes the cause. Its coverage includes email providers in sandbox or test mode, with Amazon SES named as one of them.